The intake form contract of the claude-for-manufacturing plugin is the single consistent shape into which every incoming RFQ (request for quote) collapses. It exists because RFQs follow no standard format. One arrives as a PDF drawing package with "can you do this?" in the email body, another as a spreadsheet of 40 line items and no drawings. Others are portal exports with unfamiliar field order, phone photos of a marked-up print, or forwarded threads where the real requirement sits in the fourth message down.